**Keeping one stream of work in one place in Claude**

Ongoing work, as opposed to a one-off question, benefits from a dedicated space where related chats, reference documents and settings stay together. Someone running a professional assignment, pursuing a personal goal or working with colleagues can get that space in Claude by creating a project. A project holds separate chat histories, a specific knowledge base and customized settings, and it helps with organizing information, coming up with ideas and streamlining the work.